**`TeamChatClient` constructor options in the Zoom plugin's Rivet example**

`TeamChatClient`, Rivet's client for Zoom Team Chat, receives five options in the getting-started pattern of the Zoom plugin from Anthropic's knowledge-work-plugins repository: `clientId`, `clientSecret`, `webhooksSecretToken`, `installerOptions` and `port`. The first three are read from environment variables. `clientId` comes from `RIVET_CLIENT_ID`, `clientSecret` from `RIVET_CLIENT_SECRET`, and `webhooksSecretToken` from `RIVET_WEBHOOK_SECRET_TOKEN`.

```javascript
const teamchatClient = new TeamChatClient({
  clientId: process.env.RIVET_CLIENT_ID,
  clientSecret: process.env.RIVET_CLIENT_SECRET,
  webhooksSecretToken: process.env.RIVET_WEBHOOK_SECRET_TOKEN,
  installerOptions: {
    redirectUri: process.env.RIVET_REDIRECT_URI,
    stateStore: process.env.RIVET_STATE_STORE_SECRET,
  },
  port: Number(process.env.RIVET_PORT || 8080),
});
```